**Example Claude Approvals organization policy**

This organization policy, saved in the `claude-config` repository, asks for two people by default. A change to `REVIEW.md` or under `.claude/` also needs someone from `acme/security` who isn't an author. Both rules skip the `sandbox` repository, and `mode: observe` holds off enforcement until it's removed.

```yaml
# .claude/approvals.yml, in claude-config
version: 1
mode: observe  # Remove this line to begin enforcement
rules:
  - purpose: "By default, a change takes two people."
    paths: ["org:**", "!org:sandbox/**"]
    verdict: { claude: comments, seats: 2 }
  - purpose: "A change to the review rules takes someone from security."
    paths: ["org:**/.claude/**", "org:**/REVIEW.md", "!org:sandbox/**"]
    nested: inherit
    verdict: { claude: comments, seats: [{ count: 1, from: [acme/security, "!pr/authors"] }] }
```